**Telling a user which required argument was left out**

An error for an omitted argument can say which argument is absent and how a correct call looks. In a Claude Code slash command, the test `[ -z "$1" ]` catches an empty first positional argument. A sample `/validate` command then reports "The 'file-path' argument is required.", prints the syntax under USAGE and a real call under EXAMPLE, tells the user to retry with a file path and exits:

```markdown
  USAGE:
    /validate [file-path]

  EXAMPLE:
    /validate src/app.js
```

This message comes from the "Helpful Error Messages" template in `documentation-patterns.md`, which belongs to the command-development skill of Anthropic's plugin-dev plugin.